**I'm wrapping Kafka in an MCP events server. Emit-only looks like less code, so should I just use that everywhere?**

Not for Kafka. SEP-3415, the MCP Events Extension created 2026-10-05, advises in its non-normative SDK guidance that when an upstream offers a durable cursor, authors SHOULD prefer a check function that queries the upstream directly. A check function returns the changes since a given cursor. A Kafka offset is a durable cursor, and so are Gmail `historyId`, Kubernetes `resourceVersion` and Stripe `/v1/events`. With a check function, the MCP cursor is the upstream cursor, so poll delivery survives a server restart without gaps. An emit-only event type uses a process-scoped cursor into an in-memory buffer, which a restart invalidates. Emit-only is meant for push-only sources that have no cursor-addressable change feed.